**We hand out a local config file with `bootstrapUrl` in it. I pushed `trustBootstrapDelivery` through MDM to skip the prompts, and now Claude Desktop acts as if the file doesn't exist. What happened?**

Delivering only that key through device management made the whole installation managed. A managed Claude Desktop installation ignores the local configuration file entirely, including its `bootstrapUrl`, so the app lost the address of the bootstrap server that supplies each user's configuration.

When the rest of your configuration lives in a local file, `trustBootstrapDelivery` belongs in that same file, next to `bootstrapUrl`. Take the lone key out of device management and add it to the file. Returning it from the server isn't an alternative, since the app never accepts this key from a bootstrap response.